**Comparison: missing decisions, attended and unattended**

The Claude for Manufacturing plugin meets two situations in which a person's decision is absent. Its `approval-gates.md` file handles them differently, and in neither case does the skill decide on the person's behalf.

| | Attended supplier loop (`supplier-quote-request`) | Unattended overnight run (Chain 3) |
|---|---|---|
| Who is present | The buyer | Nobody; the run cannot ask anything |
| What is missing | A supplier selection | Approval of something the run relied on |
| Required handling | A vague instruction is not recorded as a selection | The run must not block and must not decide for the user |

**In the attended case**, a buyer may say "go ahead," "use your judgement" or "pick the cheapest" before the supplier comparison has been shown. The file calls this generic continuation, wording that moves work forward without approving anything unseen, and says it is not a selection. Silence is not a selection either. A supplier going quiet is never a reason to close an event or to treat that supplier as having declined.

**In the unattended case**, the run has to keep going. Wherever an attended run would ask first, Chain 3 is told to label the result provisional, which keeps the page useful for the 6am meeting. It also prints both sides verbatim, in the spelling each data source actually used. Finally, whatever it relied on is listed as proposed, awaiting approval, and the person who reads the page accepts or rejects it. The file rules out two shortcuts for this run: applying anything silently, and presenting a provisional figure as settled.